On 2026-04-20, a Model Context Protocol community group devoted to evaluating existing and proposed tool annotations logged the first version of its charter. That group was the MCP Tool Annotations Interest Group, and the change was entered as "Initial charter". As an Interest Group it produces recommendations, while specification changes are handled by the SEP process.